Under SEP-2567 (created 2026-03-11), a state handle looks to a Model Context Protocol (MCP) client like any ordinary string in a tool result, such as `bsk_a1b2c3` returned by `create_basket`. The client's main responsibility is making sure that string survives context compaction, the summarizing of a conversation. If the handle falls in the discarded portion, the server-side state it names is orphaned. Clients that track tool-call results across compaction boundaries already handle this.